# Case review: a spreadsheet that Claude couldn't open on Windows

**Report.** A user of Claude Desktop on Windows, connected to Claude for Government, attached an Excel workbook in Chat, and Claude couldn't open it. Word files, PowerPoint files, and very large PDFs can fail for the same reasons.

**Candidates.** The administrator listed three likely causes: an outdated app, **Advanced file analysis in Chat** not being in effect for the user, or Claude Desktop failing to start Claude's workspace on the device. Advanced file analysis, like Cowork, runs its commands in the app's own virtual machine.

**App and settings.** The administrator updated the app first. An organization owner (a tenant administrator can also do this) looked up the user in **Compare config across levels** in the portal. **Claude Desktop home** was not **Chat only**, and **Advanced file analysis in Chat** and **Shell commands** were on, as required.

**Device.** The Windows checks came next. The app has to be the one installed from the `.msix` package, and the device needs the latest Windows update and must meet the Cowork virtualization requirements. All three held.

**Finding.** The app was showing **A Windows security policy is blocking Claude's workspace**. That message appears when a Group Policy or MDM policy applied to the device does one of two things: it assigns the **Log on as a service** right but omits the `NT VIRTUAL MACHINE\Virtual Machines` group, or it places that group under **Deny log on as a service**. The administrator followed *Windows security policy blocks the Cowork workspace* in the Claude Desktop documentation.

**Fallback.** Had no cause turned up, the administrator could have generated Claude Desktop's diagnostic report, reviewed the resulting bundle, and only then sent it to the agency's Anthropic representative.